**Q: Writing the event loop for custom tools on Managed Agents. Which events do I act on, and when do I stop?**

Store each `agent.custom_tool_use` event by `ev.id`. Act when Claude Managed Agents emits `session.status_idle` with `ev.stop_reason.type == "requires_action"`: for each ID in `ev.stop_reason.event_ids`, run the tool using the stored event's `name` and `input`. Track answered IDs so that you never respond twice. Stop on `end_turn` or `session.status_terminated`. In Python on the Anthropic SDK's beta surface, with `stream` opened by `client.beta.sessions.events.stream(session.id)` and `run_tool` as your own dispatcher:

```python
tool_use_events, responded = {}, set()
for ev in stream:
    if ev.type == "agent.custom_tool_use":
        tool_use_events[ev.id] = ev
    elif ev.type == "session.status_idle" and ev.stop_reason:
        if ev.stop_reason.type == "requires_action":
            for event_id in ev.stop_reason.event_ids:
                if event_id in responded:
                    continue
                tev = tool_use_events[event_id]
                result = run_tool(tev.name, tev.input)
                client.beta.sessions.events.send(
                    session_id=session.id,
                    events=[{
                        "type": "user.custom_tool_result",
                        "custom_tool_use_id": event_id,
                        "content": [{"type": "text", "text": json.dumps(result)}],
                    }],
                )
                responded.add(event_id)
        elif ev.stop_reason.type == "end_turn":
            break
    elif ev.type == "session.status_terminated":
        break
```